`sandbox_egress_restricted` is an error code that the Claude API's Deny Spend Limit Increase Request endpoint, part of the beta organization API, can return. It comes with HTTP status 403, and the code appears in the response body as the value of `error.details.error_code`. The endpoint can also return the general HTTP errors that any method of the API may return.